# Glossary: terms for reading Claude cost benchmarks

**Effort.** A Claude API parameter that sets how much the model thinks, calls tools and verifies its own work. A lower level usually reduces cost per task and is often faster. The accuracy given up depends on the task and on the model.

**Cost per solved task.** The cost of all attempts, failed ones included, spread over the tasks that were solved. This is the measure to use across model generations. Per-token comparisons mislead because the same text becomes about 30% more tokens on Claude 4.7 and later models, which makes them appear costlier regardless of what they accomplish.

**Pass-rate-driven saving.** The pattern seen where older models mostly fail. On Terminal-Bench 3 at `high` effort, Claude Opus 4.7 solved 7% of tasks at $183 USD per solved task, Claude Opus 4.8 solved 15% at $63 USD, and Claude Opus 5 solved 41% at $28 USD.

**Attempt-cost-driven saving.** The pattern seen where older models already solve most tasks, so the cost of each attempt decides the result. On Anthropic's SWE-bench Pro subset, Claude Opus 5.5 scored about the same as Claude Opus 5, each at its default effort, for 78% less per solved task.

**Saving at the older model's prices.** The upgrade saving recomputed as if prices had not changed. On the SWE-bench Pro subset, the 78% Opus saving is about 69% at Claude Opus 5's prices. The 87% saving from Claude Sonnet 5 to Claude Sonnet 5.5 is 85% at Claude Sonnet 5's prices.

**Typical-workload saving.** A broader figure than one coding benchmark gives. It is 40% on typical workloads for Claude Opus 5 to Claude Opus 5.5, and up to 30% for most work for Claude Sonnet 5 to Claude Sonnet 5.5.